Some organizations using the Claude API want to be invoiced each month, some need rate limits tailored to them, and some want direct, hands-on help. For a Claude Console organization with any of these needs (monthly invoicing, custom rate limits, or hands-on support), the route is to contact Anthropic and ask for further information.